**Error `0x80070005` when provisioning the offline package**

Error `0x80070005` ("Access is denied") can appear when `Add-AppxProvisionedPackage` provisions the offline package of Claude Desktop on third-party (3P) on Windows after the standard package was removed. Anthropic's Intune script `Install-Claude.ps1` reports the equivalent case by printing "ERROR: Access is denied." and exiting with code 1. Each signed-in user selects **☰ > File > Exit**, and the administrator retries right away. After a second failure or a different error, the administrator doesn't restart the device or have users sign out, and contacts their Anthropic representative.